After a removed user's account is permanently deleted from a Claude Team or Enterprise organization, the artifact links in an earlier export no longer work. The reason is that the organization data export records that user's artifacts as links, without copying the artifacts themselves. Even while the account still exists, links to the user's private artifacts may not open, so the export isn't a backup of those artifacts.